# Two ways the Claude Code Migration Kit enforces a rule

The Claude Code Migration Kit, a starter kit for large-scale language migrations with Claude Code, restricts its loop agents through two different mechanisms. One is configuration: deny rules, or blocked command patterns, in `.claude/settings.json`. The other is a combination of prompt contract and review.

| | Deny rules | Prompt contract and review |
|---|---|---|
| Covers | Mutating git, compiler and test commands | Edits to the rulebook, RULEBOOK.md |
| Mechanism | Pattern matching on commands | Every kit prompt queues amendments instead of applying them |
| Check | Prompts 03 and 04 confirm the file exists and refuse to fan out to parallel agents without it | A diff that touches RULEBOOK.md inside a batch is an automatic finding |

Configuration is the kit's method for in-loop bans, which it describes as "banned by configuration, not by asking nicely." The list is meant to be edited: users swap in their target's build and test commands, and they drop or adjust rules in phases when the human or the build daemon needs them back.

The rulebook is left out of the deny list on purpose. What the kit needs is "read-only for loop agents, writable for the human," and permission rules have no way to express that.

Configuration has two weaknesses that the kit acknowledges. It works only when installed, and `templates/settings.README.md` reports that in Run 2 the install was silently skipped, leaving the denies inactive for the whole run. It also stops only accidents: a determined wrapper script can bypass the patterns, so the rules are guardrails rather than a security boundary.